With no CRM linked, a request to update records yields a checklist the seller applies by hand, and with no calendar linked, a booking request yields a draft invite the seller sends. Web search plus the seller's own context feeds both outreach drafts and account research. A described meeting is the basis for call prep, an uploaded pipeline export for forecasts and pipeline review, and pasted notes or a transcript for call summaries. These are the no-connector fallbacks of the sales plugin in Anthropic's knowledge-work-plugins repository.